# A Conversation About a Stalled Evaluation Run on the Claude API

Priya had looped her deployed Python ticket classifier over a set of test tickets. The function asks Claude for a summary and an intent label. At ticket 41, the loop died with `RuntimeError: Claude declined to classify this ticket.`

**Priya:** I reused the production function unchanged. Why did it stop?

**Tomás:** It's built to. In Anthropic's example, the deployed version raises when `message.stop_reason == "refusal"`, because a declined response leaves no complete text to parse. The evaluation version counts the ticket as wrong and moves to the next one.

**Priya:** How far apart are the two functions otherwise?

**Tomás:** Two edits make it an evaluator. It takes the test case's `actual_intent` and checks Claude's predicted intent against it. It also hands back the call's token usage, so you can work out cost from input and output tokens.

**Priya:** For a declined ticket I could just return zero usage.

**Tomás:** That could understate your cost. Some refusals are billed. Look at the order right after the API call:

```python
usage = message.usage
if message.stop_reason == "refusal":
    return "", "", False, usage
```

The usage is captured first, then the stop reason is checked.

**Priya:** So the four positions line up with the normal return?

**Tomás:** Yes. The ordinary path ends with `return summary, intent, correct, usage`. A refusal gives an empty summary, an empty intent and `False` for correctness, with the real usage in the last slot. Ticket 41 then lowers your accuracy, and its token counts remain available when you calculate cost per classification.